How a Claude Code plugin's files are reached depends on how its marketplace was added. With a marketplace added from a local directory and a relative-path `source` such as `"./plugins/my-first-plugin"`, the files are read in place, so the author's edits apply at the next session start or after `/reload-plugins`. Once the marketplace is hosted at a URL or in a git repository, each user who installs from it receives a copy, and that copy goes into the plugin cache.